Weeks into testing, a developer finds dozens of idle sandboxes on his host, and separately one session whose files disappeared. Both follow from how the claude-quickstarts NVIDIA OpenShell demo works. The agent runs as the same user as the process holding its sandbox open. If that process is killed, the sandbox enters `Error`, and `on-work.sh` then deletes it along with `/workspace`.

Sandboxes that are merely stopped are never cleaned up automatically. One command removes them:

```sh
openshell sandbox delete $(openshell sandbox list --selector app=shs-openshell --names)
```

It is not limited to stopped ones: it deletes every sandbox with that label, running ones included, and their logs go with them.